Searching Go source for the literal text `interface{}` in Claude Code requires backslashes before the braces, written as `interface\{\}`, since braces are regex metacharacters. An invalid pattern, glob, or file type comes back as an error carrying ripgrep's own diagnostic message, which lets Claude fix what it sent and retry. Both behaviors follow from the engine underneath: the Grep tool runs on ripgrep and follows its regular expression syntax.